A Claude Tag Bundle separates GitHub repositories with write access from those that are read-only. In the beta Claude Tag API for Claude Enterprise organizations, read-only entries go in `read_only_repositories`, which Java and PHP spell `readOnlyRepositories` and which C# and Go spell `ReadOnlyRepositories`. Entries with write access go in `repositories`, capitalized as `Repositories` for C# and Go.